Session setup is the stage of Claude Managed Agents onboarding at which a credential takes effect. Two things happen to it there. It binds in the call that creates the session, which is one run of the agent:

```
sessions.create()
```

A smoke test also exercises it. Earlier in the flow, while the agent is being configured, the credential has only been flagged as something the user will need.